The RSVPify connector lets Claude run a campaign aimed at an event's new registrants. In the example prompt on RSVPify's Claude marketplace listing, the user asks Claude to draft a welcome email and picks the recipients by two conditions: they registered in the last 48 hours, and they are traveling from New York. Recency of registration and point of departure together define the audience.